Delivering a single frame from a virtual camera to a Zoom meeting requires the pixel buffer, its dimensions and its length. The Zoom plugin's Windows Meeting SDK example takes these from the OpenCV matrices `frame` (the original) and `yuv` (the YUV420 version), then logs a failure if the result is anything other than `SDKERR_SUCCESS`. The method doing the sending is `sendVideoFrame`.

```cpp
char* buffer = (char*)yuv.data;
int width = frame.cols;
int height = frame.rows;
int frameLen = yuv.total() * yuv.elemSize();

SDKError err = video_sender_->sendVideoFrame(buffer, width, height, frameLen, 0);
if (err != SDKERR_SUCCESS) {
    std::cerr << "sendVideoFrame failed: " << err << std::endl;
}
```